**Which Claude API failures are worth trying again, and which should just fail?**

The standard error-handling pattern for the Anthropic Python SDK marks two cases for retry. One is `anthropic.RateLimitError`: the response's `retry-after` header gives the delay in seconds, and the pattern falls back to 60 seconds when that header is absent. The other is `anthropic.APIStatusError` with a `status_code` of 500 or above, meaning a server error that you should retry later. Lower status codes in that clause are simply reported through `e.message`.

```python
try:
    response = client.messages.create(...)
except anthropic.RateLimitError as e:
    delay = int(e.response.headers.get("retry-after", "60"))
    print(f"Try again in {delay}s")
except anthropic.APIStatusError as e:
    if e.status_code >= 500:
        print(f"Server error ({e.status_code}). Retry later.")
    else:
        print(f"API error: {e.message}")
```